"Whose credentials go on the request now?" asks a developer of a veterinary appointment-summary tool. A clinic has just approved the tool's OAuth app so that the clinic pays for its own Claude usage, and the developer assumes that the back end has to sign in as the clinic.

With Linked billing, in beta on the Claude API, the back end sends requests as the developer's own operator service account, the service account set up for the app. Each request that bills the clinic names the clinic's user profile, which is the record in the developer's organization that stands for that customer. The profile's ID, such as `uprof_01HV9Z`, tells Anthropic whom to bill. The service account says who is calling, and the profile says which linked Claude organization pays.